**How do I pass the Anthropic Python client my own function for fetching a SPIFFE JWT-SVID?**

Wrap the function in `WorkloadIdentityCredentials` and pass that as `credentials`. In Workload Identity Federation this function is called a token provider, and it returns the token string. This example uses py-spiffe:

```python
import os
import anthropic
from anthropic import WorkloadIdentityCredentials
from spiffe import JwtSource

jwt_source = JwtSource()


def fetch_jwt_svid() -> str:
    return jwt_source.fetch_svid(audience={"https://api.anthropic.com"}).token


client = anthropic.Anthropic(
    credentials=WorkloadIdentityCredentials(
        identity_token_provider=fetch_jwt_svid,
        federation_rule_id=os.environ["ANTHROPIC_FEDERATION_RULE_ID"],
        organization_id=os.environ["ANTHROPIC_ORGANIZATION_ID"],
        service_account_id=os.environ["ANTHROPIC_SERVICE_ACCOUNT_ID"],
        workspace_id=os.environ.get("ANTHROPIC_WORKSPACE_ID"),
    ),
)
```

Pass the function itself as `identity_token_provider`. The SDK calls it before each token exchange, so the workload always presents an unexpired JWT-SVID (its signed SPIFFE identity token) when authenticating to the Claude API.